**Why Claude sees the whole file for each chunk**

To explain where a piece of code sits in a file, Claude has to read the file as well as the piece. Sending the two together lets it produce a short account of the chunk's contents and its place in the larger whole. A retrieval pipeline puts this account in front of the chunk and embeds only after that step. This sequence of passing chunk plus full file, generating context, prepending and embedding is how the September 13, 2024 Claude Cookbook guide produces Contextual Embeddings for Retrieval Augmented Generation.